# Design note: how a request becomes a change in Claude Code

In the Claude Code CLI, the user describes an outcome and Claude works out where it applies. Given "add a hello world function to the main file", Claude Code finds the appropriate file itself and displays the change. An approval question may come before the edit: if Claude Code asks, choosing **Yes** approves the change.

The approval step is conditional. Each session has a permission mode, which sets the actions Claude can take without asking the user first. The mode is not fixed at launch. Pressing `Shift+Tab` switches the permission mode of the current session, and it can be pressed at any time.

Plain descriptions cover much more than a hello world function. Besides adding features and fixing bugs, Claude Code accepts prompts for four other common workflows:

| Workflow | Example prompt |
| - | - |
| Refactoring | `refactor the authentication module to use async/await instead of callbacks` |
| Tests | `write unit tests for the calculator functions` |
| Documentation | `update the README with installation instructions` |
| Review | `review my changes and suggest improvements` |

For larger work, Anthropic recommends two practices that shape the request. One is to have Claude understand the code before changing it, for example by sending "analyze the database schema" ahead of a build request. The other is to split a complex task into numbered steps. A user profile feature, for instance, becomes a database table first, then an API endpoint to get and update profiles, then a webpage where users see and edit their information.